Priya is writing a Python script that runs an agent against her team's repository. On her laptop it behaves one way and on a colleague's it behaves another, and she suspects configuration files on disk are being picked up. She wants to choose which of those files count.

The Python Agent SDK (`claude-agent-sdk`) has a type for this. `SettingSource` controls which filesystem-based configuration sources the SDK loads settings from, and it has three possible values:

```python
SettingSource = Literal["user", "project", "local"]
```

Priya passes the values she wants as a list to the `setting_sources` option of `ClaudeAgentOptions`. To read the shared project file and her local project file while leaving out her global user settings, she writes:

```python
from claude_agent_sdk import ClaudeAgentOptions

options = ClaudeAgentOptions(setting_sources=["project", "local"])
```

She then hands `options` to `query()`.